A retailer reconciles supplier invoices every night with a scheduled deployment on Claude Managed Agents, set up so that the agent continues working while lookups are pending. Months later, a developer wants to swap in a different agent and assumes that compatibility was settled on the first day.

It gets checked again. The deployment has `async_tools` turned on, and async tools require a model that supports them. For a scheduled deployment, the model-support check runs when you turn `async_tools` on and also when you change the agent while it is on.

It is the same check that session creation uses. The API looks at the agent's model after any overrides and at the model of each predefined agent that the agent lists, but not at the advisor's model. Before the swap, the developer should confirm those models for the new agent, or turn `async_tools` off through a deployment update.